**Are the MCP classes usable from the normal messages client in Java?**

*I assumed MCP support was part of the standard API, so I planned to keep calling `client.messages()`. Same for context management.*

Plan on the beta client instead. In the Claude API Java SDK, the MCP classes `BetaMcpToolset` and `BetaRequestMcpServerUrlDefinition` are beta-endpoint types, and so is `BetaContextManagementConfig`. All three live in `com.anthropic.models.beta.messages`, the package that goes with `client.beta().messages()`. The MCP connector and context editing are both beta-endpoint features. When you switch, also take `MessageCreateParams` from the beta package, since `com.anthropic.models.messages` has a different class with that name.

```java
import com.anthropic.models.beta.messages.BetaContextManagementConfig;
import com.anthropic.models.beta.messages.BetaMcpToolset;
import com.anthropic.models.beta.messages.BetaRequestMcpServerUrlDefinition;
import com.anthropic.models.beta.messages.MessageCreateParams;
```